**Changed/changed conflict in a `read_write` memory store**

The changed/changed case arises in a Claude Managed Agents self-hosted sandbox (beta) when a memory was modified in the store and its local file was also modified since the previous sync. For a store attached with `access: "read_write"`, the store wins. At the next sync the worker, the process that moves memories between store and sandbox, overwrites the local file with the store's version. The agent's change is lost even though its tool call succeeded.